**Is a chat without memory hidden from other chats?**

*I started a chat without memory in Claude Desktop on third-party (3P), so I assume my other chats can't see it. Correct?*

No, the limit runs one way. From a task or chat without memory, Claude can't use its search of your other sessions. Other chats and tasks can still find that session, though, so going without memory doesn't hide it.

Claude's second way to reach other sessions is the list of tasks, which works only in a task. In Claude Desktop 20.10192.0 or later, Claude can't use that list from a task without memory either.